**Works in the shell, fails in the session**

On a machine lacking a GitHub SSH key, a `github`-sourced plugin may install fine from the terminal and then fail to install or update through `/plugin` in a Claude Code session. The two paths differ. From the shell, `claude plugin install` is able to switch to HTTPS unaided and reports `SSH not configured, cloning via HTTPS`, whereas the in-session command has no such fallback. A successful shell test therefore doesn't show that these users can do without `CLAUDE_CODE_PLUGIN_PREFER_HTTPS=1`.